Michael Whittle, Founder and CEO of the sermon-to-content company Pulpit AI, said his company was excited to continue its partnership with Anthropic to help pastors connect with their congregations. In Anthropic's case study he put numbers on the opportunity: "With 5 million sermons delivered worldwide to 2 billion Christians every week, the impact is enormous!" The figures are Whittle's own statement of the scale involved.